**A folder that a Mac refuses to create**

A freelance developer is prototyping an invoice-sorting agent on her MacBook. She tries to make `/workspace`, the working directory in the sample code for Claude Managed Agents self-hosted workers (beta), and `mkdir` fails.

On macOS the root volume is read-only, so `mkdir` can't create `/workspace`. She creates `~/workspace` instead. The worker, which is the process that claims agent sessions, needs that directory to exist before it starts.

A second detail affects her code. The SDK doesn't expand `~`, so `workdir="~/workspace"` is the wrong value. She prints the full path first:

```bash
mkdir ~/workspace
echo ~/workspace
```

The printed path goes wherever the sample had `/workspace`. If the output is `/Users/dana/workspace`, her Python SDK worker looks like this, with an `AsyncAnthropic` client and the environment ID and key already defined:

```python
worker = EnvironmentWorker(
    client,
    environment_id=environment_id,
    environment_key=environment_key,
    workdir="/Users/dana/workspace",
)
```